A developer at a travel booking company maintains a Git repository of plugins for Claude Enterprise. To see whether it would import cleanly, he connects it in claude.ai, looks at what failed, and disconnects it again.

The Plugins API (Claude Enterprise only, Enterprise Admin API key) offers a dry run. Two endpoints report what synchronizing the repository as a plugin marketplace would do, and neither connects or stores anything:

- `POST /v1/organizations/plugin_marketplaces/validate_repository` reads a public GitHub repository.
- `POST /v1/organizations/plugin_marketplaces/validate_archive` reads an uploaded `.zip` of the marketplace directory.

If his repository is public on GitHub, the first one fits. If it is private or lives on another host, `validate_repository` cannot read it, so he zips the directory and uses `validate_archive`. Both report whether `marketplace.json` is well-formed, which plugins would be skipped and why, and which have warnings.